A developer building an invoice-reconciliation agent removes a vendor lookup tool from a session. Afterward the agent reports an error about that tool, yet the event log shows no call at all.

This is expected in a Claude Managed Agents session with async tools, a beta used with the `managed-agents-2026-04-01` header. There the agent works by starting scripts, and a script reaches files, the network and credentials only through calls to tools. When the agent or a script calls a tool that the session doesn't have, the call doesn't run and has no event, and the agent gets an error. An agent that calls one of its tools outside a script gets the same result.

One failure looks different: a call to a tool of an MCP server that the API couldn't use also fails, but it can have events.